At a logistics startup, an agent built on Claude Managed Agents compiles shipment digests for each dispatcher. A dispatcher left on Friday, and the developer retired her vault, the set of third-party credentials registered for her. He then saw something odd: a digest job started that morning kept going, but Monday's scheduled job errored out.

Both outcomes follow from archiving with `POST /v1/vaults/{id}/archive`. Sessions already running continue. Any future session that references the archived vault fails.

The Monday job failed because its session creation still passed the old ID in `vault_ids`. His scheduler should drop that dispatcher's jobs or reference an active vault. A session that continues does not keep its credentials frozen, though: they are re-resolved periodically, so archival takes effect in running sessions without a restart. Vaults are a beta feature requiring the header `managed-agents-2026-04-01`.